When no pre-set theme fits an artifact, a new one can be made, but it has to be shown for review and verification before it is applied. Claude is directed to pick colors and fonts from whatever basic description was provided, model the result on the existing themes, and give it a name in the same style that describes what the combination represents. This rule comes from the "Create your Own Theme" instructions of theme-factory, a skill in Anthropic's GitHub repository anthropics/skills.